Dmitri, a consultant, has a Team plan login from his employer and an older Console sign-in saved on the same laptop. One afternoon Claude Code stops mid-project. Another day, after he signs the laptop in to a different account, his Remote Control session ends too. He asks whether something is broken.

Both match changes in Claude Code 2.1.340. When a Team or Enterprise login expires, Claude Code now usually stops, instead of continuing on a saved Console sign-in. The changelog says "usually", so this is the common case and not a guarantee.

The same release changed Remote Control in two ways. It stops when the computer signs in to a different account. In the desktop app, it also starts without earlier messages that belong to another account, so Dmitri should not expect those messages to be there.